**What does the Content Credential on a code execution file claim? That Claude authored it from scratch?**

The wording is more careful than that. On the Claude API, a supported image, video, or audio file that Claude produces in the code execution sandbox, downloaded through the Files API, has a cryptographically signed C2PA manifest in its metadata. The manifest names Anthropic as the issuer, carries a timestamp, and records this action description:

> "Claude provided this file at the request of a user and may have created or modified the file contents."

So the statement is that Claude provided the file and may have created or changed it. The manifest holds no information about you as the developer, your organization, or the request.